A genealogy site turns family-tree records into short biographies with Claude. Its C# code keeps the streamed reply in a variable, loops over it once to count events for a progress display, then loops again to render the text. The developer assumed the second loop replayed data already held in memory.

It does not. In the Claude API C# SDK, the stream returned by `client.Messages.CreateStreaming(parameters)` is not a cached result, and every pass over it sends a new request to the API. Two loops mean two requests. The code should go over the stream once and do all of its work in that pass, with an aggregator gathering the events so that the final `Message` is available afterwards. Here `parameters` is the `MessageCreateParams` request:

```csharp
var aggregator = new MessageContentAggregator();
int eventCount = 0;
await foreach (RawMessageStreamEvent streamEvent in client.Messages.CreateStreaming(parameters).CollectAsync(aggregator))
{
    eventCount++;
}
Message message = aggregator.Message();
```